# Decision guide: how much of /ship will you get?

Claude Code's `/ship` command can commit, push, and open a pull request, review it, and then run a watch, in which Claude keeps working on checks, comments, and conflicts. Two things determine how much of that is available: where the code is hosted, and how your session reaches Claude.

**Is the code on GitHub?** Everyone who has `/ship` gets the commit, the push, and replies. For GitHub Enterprise, the setup is a sign-in with the GitHub CLI (`gh`), version 2.63 or later, adding `--hostname <host>` to `gh auth login`.

**Is it on GitLab, Bitbucket, or Azure DevOps?** Look at the session:

| Session | Commit, push, and replies |
| :- | :- |
| Claude API key | Not available |
| HIPAA-ready organization | Not available |
| Claude apps gateway | Not yet available |
| Cloud provider such as Amazon Bedrock | Not yet available |

All four kinds of session can still get a review and a limited watch.

**Does your company run its own GitLab or Bitbucket Data Center server?** You can connect it to `/ship` and `/steward`, the command that starts a watch without a review. The same four session types are excluded from connecting. Connect only a server you trust, since both commands send it your saved password or token.

**Is it Azure DevOps Server, Gitea, or GitLab under a subpath?** Plan to open the pull request yourself: commit on a branch other than the default branch, run `git push -u origin <branch>`, and create the pull request on the host. A watch there is able to fix conflicts and push, though it has no view of checks or comments.